**Q: I added `Edit(.claude/**)` to my allow list so Claude Code could tweak its own config without bugging me, and it still prompts. Did I get the pattern wrong?**

The pattern isn't the problem. `.claude` is a protected path, with a few exceptions, and `permissions.allow` rules in settings files don't pre-approve writes to protected paths. The safety check runs before Claude Code evaluates allow rules from settings, so `Edit(.claude/**)` in `~/.claude/settings.json` or `.claude/settings.json` doesn't change the result.

Your permission mode determines the outcome: `default` and `acceptEdits` prompt, `auto` routes the write to the classifier, `dontAsk` denies it, and `bypassPermissions` allows it. In modes that prompt, the prompt for a write to the project's `.claude/` folder or to `~/.claude/` can offer an option allowing edits there for the current session.